An auction marketplace takes in tens of thousands of seller descriptions each hour. For every one it must pick a category, pull out brand and condition, and send questionable items to the right review queue, all before the seller's confirmation screen loads. The developer needs to pick a model.

Claude Haiku 5.5 is the one to consider, because it is built for high-volume, latency-sensitive work. Its typical uses match the marketplace's steps: classification for the category, extraction for brand and condition, and routing for the review queue. Subagent tasks, where a larger agent hands off smaller pieces of work, are another typical use. Claude Haiku 5.5 has adaptive thinking on by default, deciding for itself when and how much to think, and the optional `effort` parameter lets the developer trade response quality against speed and cost.